Being designed to work with the Claude API does not make a service an Anthropic product. Ownership and operation can rest with an outside company, with no endorsement from Anthropic. This is the status of the remote MCP servers that Anthropic shows as examples for use with its MCP connector API: each is a third-party service offering tools over the MCP protocol, and none is owned, run or endorsed by Anthropic.